An auction house has Claude describe each lot while staff watch the text come in. The Java developer wants the per-piece logic and the failure logic in one object, with the original exception preserved when something breaks.

The Anthropic Java SDK's `AsyncStreamResponse.Handler` holds both callbacks and is passed to `subscribe()`. Every streamed event reaches `onNext(RawMessageStreamEvent chunk)`. At the end, `onComplete(Optional<Throwable> error)` runs, and when a failure is present, `error.get()` returns it for rethrowing.

```java
client.async().messages().createStreaming(params).subscribe(new AsyncStreamResponse.Handler<>() {
    @Override
    public void onNext(RawMessageStreamEvent chunk) {
        IO.println(chunk);
    }

    @Override
    public void onComplete(Optional<Throwable> error) {
        if (error.isPresent()) {
            throw new RuntimeException(error.get());
        } else {
            IO.println("Lot description complete");
        }
    }
});
```

The `isPresent()` check comes first because a stream that ended normally has no failure to fetch. `client` is an `AnthropicClient`, `params` is the `MessageCreateParams` for the lot, and `IO.println` is JDK 25's output method.